Pictures can appear right inside a Claude conversation, next to the written answer, without the user adjusting any image-specific option. Claude finds them on the web and shows them in the chat. The only prerequisite is that web search be enabled with a model that supports it, for example Fable 5.2 or Sonnet 4.6, because these image results come bundled with the web search feature.